**Q: How do I uninstall the Claude add-in from Outlook on Windows or the web?**

In Outlook on the web or Outlook on Windows, select More Apps on the navigation bar or All Apps on the ribbon, then Add apps. On the Apps page, choose Manage your apps, locate Claude, select More options, and then Remove.

Classic Outlook varies a little. After All Apps, the button reads Add Apps or Get Add-ins, depending on your version or account type. Get Add-ins opens the Add-Ins for Outlook dialog rather than the Apps page, so you remove Claude for Outlook from that dialog. If no remove option exists, your administrator manages the add-in and has to remove it.